**Three Claude products with AWS in the name: what separates them?**

*Bedrock, Platform on AWS, Managed Agents. I'm lost. Quick map?*

**Claude in Amazon Bedrock** serves Claude through the Messages API on the `bedrock-mantle` endpoint. It runs on AWS-managed infrastructure, with AWS-native authentication and billing.

**Claude Platform on AWS** is the alternative that Anthropic operates. It bills through AWS Marketplace.

**Claude Managed Agents for Amazon Bedrock** is the product for running agents on Amazon Bedrock.

Between the first two, the dividing question is who operates the service: AWS manages the infrastructure behind `bedrock-mantle`, while Anthropic operates Claude Platform on AWS. Look at the third when your goal is to run agents on Bedrock.